Every Monday, a yoga studio owner named Noor sets up a Zoom class with the same options, and she wants her booking app to save a well-configured class as a reusable starting point and show her the ones already saved. Zoom handles this with meeting templates. In the partner-built Zoom plugin of anthropics/knowledge-work-plugins, the granular scopes reference gives her developer the two permissions involved. "List meeting templates" uses `meeting:read:list_templates`. "Create a meeting template from an existing meeting" uses `meeting:write:template`. Each is also available with an `:admin` or `:master` suffix, giving for instance `meeting:read:list_templates:admin` and `meeting:write:template:master`. Showing saved templates is a `read` and saving a new one is a `write`, so an app that does both needs a scope from each endpoint.